**Git LFS and Claude Code plugins**

Git LFS (Large File Storage) is the wrong place for any file a Claude Code plugin depends on. Claude Code clones a repository onto the user's machine in two situations: when the user adds a marketplace hosted in git, and when the user installs a git-based plugin listed in that marketplace. Neither clone downloads LFS content. A file tracked by Git LFS therefore shows up as a pointer file rather than as its real contents. Marketplace operators should commit the files a plugin needs as ordinary git files.